`stop_reason: "max_tokens"` on a Claude API response means that generation hit the request's `max_tokens` cap and was cut off mid-thought. Code that handles this stop reason should record the attempt as failed. It should not resend the request with the same `max_tokens` value. For agentic work the usual cap is 64,000, unless the Effort documentation recommends a different value for the target model.